Customers of a self-hosted helpdesk product choose in a settings menu how their ticket summaries reach Claude through AWS. Behind the menu, the developer wrote one function that always creates the same SDK client and only swaps the address. That design overlooks that every AWS offering of Claude has an SDK client of its own.

| Menu choice | SDK client |
| --- | --- |
| Claude Platform on AWS | `AnthropicAWS` (in beta) |
| Amazon Bedrock `bedrock-mantle` | `AnthropicBedrockMantle` |
| Amazon Bedrock `bedrock-runtime` | `AnthropicBedrock`, or the Bedrock SDK |

The function should branch on the menu choice and create the matching client. Two details belong in the product's release notes. The client for Claude Platform on AWS is in beta, and its name varies by SDK language (TypeScript spells it `AnthropicAws`, for example). For `bedrock-runtime` there are two options, `AnthropicBedrock` and the Bedrock SDK.